A manager asks Kwame to prove that his cost-saving change to the company's Claude API integration actually does something. Timing requests with a stopwatch has not convinced anyone.

Better evidence sits in the API response. With prompt caching enabled, meaning repeated content is marked with `cache_control` for reuse, the response's usage figures show what happened:

- On the first request, `cache_creation_input_tokens` gives the number of tokens written to the cache.
- On follow-up requests, `cache_read_input_tokens` gives the same number, this time as tokens read back.
- After the content changes, new cache creation tokens appear.

Kwame logs both fields across a few identical calls made within the 5-minute default lifetime. A creation count followed by matching read counts demonstrates that the cache is working. Creation tokens reappearing in quick succession would point him toward content that is changing between requests.